A student named Tomás is building a study assistant on the Claude API. He wants details about a lecture PDF stored with the Files API, and his first draft puts the document's name, `document.pdf`, at the end of the URL. He is unsure whether the name, a query string or something else is what identifies the file.

The Get File Metadata endpoint, `GET /v1/files/{file_id}`, takes exactly one path parameter. A path parameter is a value placed directly inside the URL path. Here it is `file_id`, a string holding the ID of the File. An ID looks like `file_011CNha8iCJcU1wXNR6q4V8w`, and that value belongs where Tomás had typed the filename:

```bash
FILE_ID=file_011CNha8iCJcU1wXNR6q4V8w
curl https://api.anthropic.com/v1/files/$FILE_ID \
    -H 'anthropic-version: 2026-10-21' \
    -H "Authorization: Bearer $ANTHROPIC_API_KEY"
```

The filename comes back in the response, as the `filename` field.